Preparing for a deposition calls for an outline of documents, topics, impeachment and exhibits linked to the theory of the case, and the litigation-legal plugin (GitHub repository anthropics/claude-for-legal) builds one with `/litigation-legal:deposition-prep`. For an outgoing demand letter, the plugin produces a .docx draft behind a privilege / FRE 408 (Federal Rule of Evidence 408) gate, adds a checklist for after sending and offers to open a matter. That drafting task is invoked as `/litigation-legal:demand-draft`.